Moving a Java service to a just-released Claude model does not require waiting for a matching constant in the Anthropic Java SDK. Typed `Model.*` constants arrive later than the models they name. The way around that lag is to write the id in quotes, for example `"claude-opus-5-6"` for Claude Opus 5.6. The builder call that takes it is the `.model(String)` overload of `MessageCreateParams.builder()`, which works for any model id on the Claude API.

```java
MessageCreateParams params = MessageCreateParams.builder()
    .model("claude-opus-5-6")  // id passed as a String
    .maxTokens(16000L)
    .addUserMessage("Explain what a hash map is.")
    .build();
```